During code review of a Ruby app that manages community-theater rehearsals, a teammate marks `display_` as a typo. The line asks Claude to return a summary of its reasoning, and another file spells the same option without the underscore.

Both spellings can be right. The option is `display`, part of the Messages API `thinking` field, and it sets which text Claude's thinking blocks hold. In Ruby, the name depends on how the value is built. A plain hash takes `display:`:

```ruby
thinking = { type: "adaptive", display: "summarized" }
```

The typed Ruby class spells the option `display_`, with a trailing underscore. The reviewer should therefore check which form each line uses: no underscore in a hash, underscore in the typed class. In either form, combining the option with thinking type `"disabled"` or `"between_tools"` returns a 400 error.